**Q: Setting up a fresh Claude Enterprise org. Do I need to create a marketplace before my pipeline's first plugin upload?**

You don't. When an upload names no marketplace, it goes to your organization's library marketplace. That is the organization-owned marketplace (a container of plugins) with the `manual` source, meaning that its plugins are uploaded and not synchronized from Git. The library marketplace is created the first time something is uploaded to it, so it doesn't exist in an organization where nothing has been uploaded to it yet.

Your pipeline can call `POST /v1/organizations/plugins` with an Enterprise Admin API key that has the `write:plugins` scope. That scope grants no reads, so add `read:plugins` if the pipeline reads the plugin back.